**I'm designing a code-review team in Claude Managed Agents. Could each reviewer subagent ask the advisor model for a second opinion, or could the lead agent message it with `send_to_agent`?**

Neither works. In Managed Agents multiagent orchestration (beta), the advisor is a model that the session's primary thread consults mid-turn for strategic guidance, and it sits outside the subagent system. Subagents have no way to consult it; that ability belongs to the primary thread alone. The tools built for subagents skip it too: `list_agents` leaves the advisor out of its results, and `send_to_agent`, the tool for sending a subagent a follow-up message, can't deliver to it. Plan the team so that the lead agent on the primary thread consults the advisor, for instance before finishing the review. Advisor models aren't available on Amazon Bedrock.